Claude Haiku 5.5 targets high-volume, latency-sensitive tasks such as classification, extraction and routing. It accepts all five levels of the effort parameter (`low`, `medium`, `high`, `xhigh`, `max`), and `medium` is both the default and the recommended start for most work, agentic coding included. Knowledge work, longer agent tasks and strict instruction following call for `high`. Use `xhigh` or `max` only where evals show better quality, and at those levels compare performance, cost and speed against Claude Sonnet 5.6.